`Request too large (max 32MB). Double press esc to go back and try with a smaller file.` was the message that Claude Code versions before v2.1.212 showed when a conversation had accumulated enough images; such conversations failed with it on every turn. A second limitation lasted until v2.1.229: earlier versions gave the attachment advice for every too-large rejection, including cases where compacting couldn't help.